privco-mcp-search is the skill included in the PrivCo Data plugin in the Claude marketplace. Its job is to tell Claude how to use the PrivCo MCP (Model Context Protocol) tools correctly when handling company, people and funding queries. The skill's description identifies those tools by a name pattern in which the asterisk is a wildcard:

```
mcp__privco-data-mcp__*
```